Seat 14C sold out a moment before a concert ticketing agent tried to hold it. Claude had asked, in one turn, to hold the seat and to email a confirmation. The agent runs such requests in order, so it rightly never sent the email, and the developer simply left that second request unanswered.

Under parallel tool use on the Claude API, every `tool_use` block needs a `tool_result`, including a call the developer chose not to run. For the skipped call, return a result with `is_error: true` and a brief explanation:

```json
{
  "type": "tool_result",
  "tool_use_id": "toolu_02",
  "is_error": true,
  "content": "Not executed: the preceding hold_seat call failed."
}
```

This block travels in the same user message as the result for the failed hold. The wording here is the developer's own. The computer use and browser use tools differ, as each defines the exact text for skipped calls.